The tool debug panel is a small web UI in Anthropic's computer use reference implementation that exercises each tool individually. A developer can take a screenshot, capture click coordinates, type, scroll, and zoom. Anthropic's May 13, 2026 guide to computer and browser use with Claude calls it useful for confirming that the capture pipeline and coordinate scaling are actually producing what is expected. It is started with:

```
uvicorn debug.server:app --reload
```